A head of operations at a retailer sees a tidy memo about a proposed AI tool, produced with the legal team's new software, and asks whether he can treat it as the legal department's final answer and go ahead.

He cannot. The memo came from the `ai-governance-legal` plugin in Anthropic's claude-for-legal repository, whose README says: "Every output is a draft for attorney review — cited, flagged, and gated — not a legal conclusion." The README splits the labor in two. The plugin does the work of reading the documents, applying the team's playbook, finding the issues and drafting the memo. A lawyer then reviews, verifies and decides. So the memo should go to the company's counsel, who checks it and makes the decision before anyone acts on it.